**Q: New to tracing here. What's the simplest way to see spans for my Claude API calls in the terminal? I'm using the Anthropic Java SDK.**

Build an OpenTelemetry tracer provider with a `LoggingSpanExporter`, which prints each span (a record of one traced operation) to the console. Register that provider globally, create the Anthropic client afterwards, and close the provider once your calls are finished:

```java
var tracerProvider = SdkTracerProvider.builder()
    .addSpanProcessor(SimpleSpanProcessor.create(LoggingSpanExporter.create()))
    .build();
OpenTelemetrySdk.builder()
    .setTracerProvider(tracerProvider)
    .setPropagators(ContextPropagators.create(W3CTraceContextPropagator.getInstance()))
    .buildAndRegisterGlobal();

var client = AnthropicOkHttpClient.fromEnv();
// ... make calls ...
tracerProvider.close();
```

The `buildAndRegisterGlobal()` step comes before `AnthropicOkHttpClient.fromEnv()`, and `tracerProvider.close()` comes last. Keep the `setPropagators` line too, since OpenTelemetry for Java registers no propagator when you build it in code.